Cell type, cell state and trajectory belong to biology, while technology, study and lab effects belong to the system that produced the data. Keeping these two categories apart, under the labels "biological variation" and "system variation", is what the scvi-tools skill in Anthropic's bio-research plugin says one extension of scVI does. The model is sysVI, which stands for System Variational Inference.